Thirty, forty and fifty lines are the target lengths for three consecutive parts of a generated trial protocol: 30 for the text on future use of stored specimens and data (10.4), 40 for key roles and study governance (10.5), and 50 for safety oversight (10.6). These budgets sit inside Section 10, Supporting Documentation and Operational Considerations. They come from `references/04-protocol-operations.md`, the Step 4 instructions titled "Clinical Protocol Operations and Statistics" in Anthropic's clinical-trial-protocol skill, part of the `anthropics/life-sciences` repository.